A commercial counsel has closed out every issue on a services agreement. He wants help getting signatures, but he doesn't want anything sent before he says so.

The vendor-agreement-review skill in Anthropic's claude-for-legal repository describes a DocuSign integration with two conditions. The DocuSign MCP, the connector to that signing service, must be connected, and the agreement must be ready to sign, meaning all issues are green or all have been accepted. When both hold, Claude offers to generate the envelope and to route it to signers in the right order per the escalation matrix kept in the plugin's CLAUDE.md.

The skill forbids sending anything for signature without explicit instruction. It tells Claude: "'Ready to sign' is the lawyer's call, not yours." A clean review therefore leads only to an offer, and sending waits for his instruction.